Employees at a design-asset library sign in through its Claude connector without trouble. An outside customer tries it and Claude's approval page reads "Can't sign in to" followed by the app's name.

The OAuth app's **Who can link** setting explains this. In signing in with Claude, a Beta Service, people outside the Claude Console organization get that message when **Who can link** is limited to the organization.

The fix is to open the app to other people, and the outcome depends on approval. If Anthropic has approved the app, anyone can sign in after a few minutes. If it hasn't, only test users can sign in until approval arrives. In that second case, members who aren't test users also lose sign-in, so the developer should check the app's approval before changing the setting.